When a task in Claude Desktop reaches a step that no connector can do, Opus, Sonnet, and Haiku 5.5 and later carry it out on the app's own website in the built-in browser. This behavior began with v20.3155.1 on 2026-12-24, in third-party (3P) deployments that have `builtinBrowserEnabled` set to `true`. An administrator who doesn't want Claude on a particular site lists it in `builtinBrowserBlockedDomains`.